**`CLAUDE_CODE_MCP_TOOL_IDLE_TIMEOUT`**

`CLAUDE_CODE_MCP_TOOL_IDLE_TIMEOUT` sets, in milliseconds, how long a Model Context Protocol (MCP) tool call in Claude Code may go without a response or progress before it fails. A value of `0` removes the idle limit. The defaults depend on the server type:

- **stdio**: 30 minutes
- **HTTP, SSE, WebSocket, and claude.ai connector**: five minutes
- **IDE and SDK in-process**: no idle limit

When a server's configuration entry has a longer `timeout`, calls to that server can stay idle for that long.